To stop an app from checking your current name and email on your Claude account after you signed in to it with Claude (a beta feature), open the list titled "External apps you signed in to with Claude." It's under Settings > Account in Claude, or Settings > Profile in the Claude Console. This step leaves your account and data with the app in place, and you stay logged in there. From the menu beside the app, choose "Unlink" and confirm it.